**Where the accepted MCP design for the issuer parameter is recorded**

A developer who wants to see how the Model Context Protocol (MCP) originally settled on recommending an issuer (`iss`) parameter in authorization responses will find that design in SEP-2468. This Standards Track proposal dates from 2026-03-25, carries the title "Recommend Issuer (iss) Parameter in MCP Auth Responses", and is marked Final. Because it is frozen as accepted, any later protocol revisions are missing from it. The binding rules today come from the current MCP specification together with its changelog.